**Reviewing a federation rule by its ID prefixes**

Prefixes make it quick to spot a misplaced ID when reviewing Claude API federation for an AKS (Azure Kubernetes Service) workload. A value starting with `fdis_` identifies the federation issuer and belongs in `issuer_id`. One starting with `svac_` identifies the service account and belongs in `target.service_account_id`, next to `"type": "service_account"`. One starting with `wrkspc_` identifies the workspace and belongs in `workspace_id`. All three appear in the example Anthropic federation rule `azure-inference-worker`, along with `"oauth_scope": "workspace:developer"`.